**Q: Is the setup ServiceAccount in the MCP tunnel Helm chart always called `mcp-tunnel-setup`? I want to hardcode it in my federation rule.**

Not always. The setup component runs under its own ServiceAccount in the release namespace, and the name follows Helm's `fullname` convention. For a release named `mcp-tunnel` it is `mcp-tunnel-setup`; in namespace `mcp-tunnel`, the Workload Identity Federation rule's subject is then:

```
system:serviceaccount:mcp-tunnel:mcp-tunnel-setup
```

For any other release name, confirm the actual name before you create the rule:

```bash
helm template <release> ... | grep -A2 'kind: ServiceAccount'
```

Build the subject from your namespace and the setup ServiceAccount name shown there. This applies to programmatic-access installs of MCP tunnels on Claude Platform, which are in research preview.